Returns-analysis, a skill in Anthropic's anthropics/financial-services repository, has Claude build four two-way sensitivity matrices for a private equity deal. The first sets entry multiple against exit multiple, and its template runs entry 7x to 10x against exit 6x to 10x. The second is EBITDA growth vs. exit multiple at fixed entry. The third is leverage vs. exit multiple at fixed entry and growth, and the fourth is hold period vs. exit multiple. Every cell shows both internal rate of return and multiple on invested capital in an "IRR / MOIC" format.